`IMeetingChatController` and `IMeetingParticipantsController` handle chat and participant management in the Zoom Windows Meeting SDK. In the advanced bot example of the Zoom plugin's guide (partner-built, in Anthropic's knowledge-work-plugins repository), a listener registered on the chat controller lets the bot respond to commands, and `SendChatTo()` posts "Bot is ready!" to everyone. A listener on the participants controller tracks who joins or leaves.

```cpp
IMeetingChatController* chatCtrl = meetingService->GetMeetingChatController();
chatCtrl->SetEvent(new ChatCommandListener());
chatCtrl->SendChatTo(L"everyone", L"Bot is ready!");

IMeetingParticipantsController* participantsCtrl = meetingService->GetMeetingParticipantsController();
participantsCtrl->SetEvent(new ParticipantsEventListener());
```